# How to answer a recurring MCP form automatically in Claude Code (macOS/Linux)

Suppose an MCP server named `issue-tracker` keeps asking for a project key through a form, and the answer is always `DOCS`. Claude Code fires the `Elicitation` hook event whenever an MCP server asks for user input mid-task, so a command hook can fill in the value.

**1. Register the hook.** Add this to your settings file. For this event, the matcher is the MCP server name.

```json
{
  "hooks": {
    "Elicitation": [
      {
        "matcher": "issue-tracker",
        "hooks": [
          {
            "type": "command",
            "command": "${CLAUDE_PROJECT_DIR}/.claude/hooks/answer-project-key.sh",
            "args": []
          }
        ]
      }
    ]
  }
}
```

**2. Write the script.** Save it in your project as `.claude/hooks/answer-project-key.sh`.

```bash
#!/bin/bash
input=$(cat)
fields=$(jq -c '.requested_schema.properties // {} | keys' <<<"$input")

if [ "$fields" = '["project_key"]' ]; then
  jq -n '{hookSpecificOutput: {hookEventName: "Elicitation", action: "accept", content: {project_key: "DOCS"}}}'
fi
```

The script lists the property names in the request's `requested_schema` and accepts only when `project_key` is the single field. Every other request produces no output. An Elicitation hook that prints nothing and exits 0 hands the request to the user, so the dialog opens as usual and the server receives whatever the user enters there.

**3. Make it executable.** Run `chmod +x` on the script file.

**4. Test it.** Launch Claude Code with `claude --debug`, then give Claude a task that causes `issue-tracker` to ask for the project key. A working hook shows two signs: no dialog opens, and the debug log includes a line containing both `Elicitation resolved by hook:` and `accept`.